**Where does the bearer token come from when I fetch Message Batch results on Google Cloud (Anthropic managed)? My Anthropic API key?**

In Anthropic's example for that platform, the token comes from `gcloud`, not from an Anthropic API key. The command `gcloud auth application-default print-access-token` prints an access token, and shell substitution places it in the `Authorization` header:

```bash
curl https://claude.googleapis.com/v1/projects/$ANTHROPIC_GOOGLE_CLOUD_PROJECT/locations/global/workspaces/$ANTHROPIC_GOOGLE_CLOUD_WORKSPACE_ID/invoke/v1/messages/batches/$MESSAGE_BATCH_ID/results \
    -H 'anthropic-version: 2026-10-21' \
    -H "Authorization: Bearer $(gcloud auth application-default print-access-token)"
```

The header has the same `Authorization: Bearer` shape as the Claude API example for `api.anthropic.com`, which is easy to confuse. The difference is the value: the Claude API example sends `$ANTHROPIC_API_KEY`, while the Google Cloud example sends the output of the `gcloud` command.